A developer deploying an invoice-sorting agent needs to tell the process on her server which job queue to watch and how to prove that it may do so. Her deployment tool injects settings as environment variables, so she would prefer a short start command.

The `ant` CLI worker for self-hosted Claude Managed Agents (beta) takes both values as flags. `--environment-id` names the environment to poll for work, and `--environment-key` authenticates the worker with that environment. The worker also reads them from two variables, which you set on the worker host:

```bash
export ANTHROPIC_ENVIRONMENT_ID="<environment id>"
export ANTHROPIC_ENVIRONMENT_KEY="<environment key>"
ant beta:worker poll
```

`ANTHROPIC_ENVIRONMENT_ID` corresponds to `--environment-id`, and `ANTHROPIC_ENVIRONMENT_KEY` corresponds to `--environment-key`. With both supplied by her deployment tool, she can leave the two flags off.